Samuel is an outside privacy consultant who advises a publisher in the morning and a logistics firm in the afternoon. He wants what he works on for one client kept apart from what he works on for the other.

The Privacy Legal plugin on the Claude marketplace includes `matter-workspace` for multi-client practitioners like him. It manages matter workspaces, and its stated purpose is to keep one client's or engagement's context separate from every other. The listing names five operations: create, list, switch, close, and detach, which it marks as practice-level. Samuel could create one workspace for the publisher and another for the logistics firm, switch between them at midday, list them to see what exists, and close one when its engagement ends. For work that belongs to no single matter, he can detach to practice level.